**`multi_file_format` query parameter**

`multi_file_format` is the single query parameter of Download Code Artifact Version Content, the Compliance API endpoint at `GET /v1/compliance/apps/code/artifacts/{artifact_id}/versions/{version_id}`. It is an optional string, so a request can omit it. When it is set, `zip` is its only value. The parameter asks for a ZIP archive when a version cannot be returned as a single file, and it is added to the URL like this:

```
/v1/compliance/apps/code/artifacts/{artifact_id}/versions/{version_id}?multi_file_format=zip
```